**We already filter domains for web search in the Messages API. I assume that moving to Claude Managed Agents means I keep sending the same filter on each request?**

The field names carry over, but their location changes. In the Messages API, `allowed_domains` or `blocked_domains` sits on the `web_search` or `web_fetch` tool definition inside the request. Claude Managed Agents (beta header `managed-agents-2026-04-01`) takes those same two fields on the agent toolset, the `agent_toolset_20260401` item whose `configs` entries configure each built-in tool.

Check the length of your lists before you migrate. A Managed Agents list is limited to 64 domains, so an allowlist or blocklist with more entries than that has to be trimmed first.